**Q: I keep running into strings like `managed-agents-2026-04-01` while reading about Claude Managed Agents. What are they for?**

That string is a beta header. On Claude Platform, beta headers let you reach experimental features and new model capabilities before they become part of the standard API.

`managed-agents-2026-04-01` is the one that dynamic workflows require. Dynamic workflows is the Claude Managed Agents feature that lets an agent write a program to run many other agents and then start runs of that program. It's in beta on every model, on the Claude API, Claude Platform on AWS, and Claude Models on Google Cloud (Anthropic managed). Because it hasn't yet joined the standard API, the header is how you get access to it.